Running out of usage credits in Claude Code leads to adding more, but the timing depends on the situation. While Claude Code waits for an auto-reload, top up only when the request keeps failing after that wait; this state appears as `Out of usage credits · waiting for auto-reload`. When credits are exhausted before an answer completes, go ahead and add them; the message in that case is `Usage credits ran out before the response was finished.`